The Figma MCP server, available in the Claude marketplace as the Figma connector, can turn prompts written to Claude into diagrams in FigJam. Its listing names flow charts and Gantt charts specifically and adds that other diagrams are possible too. This capability is one of the connector's key features and carries the heading "Map your flows with diagrams."